Headers in a veterinary clinic's scheduling backend are built by stacking: a base list for every request to Claude Platform, plus one extra entry per optional feature. The pattern served well until the team gave its appointment agent stored memory, and those new requests came back with status 400.

Stacking is the cause. In Claude Managed Agents, which is in beta, the base header is `managed-agents-2026-04-01`. On memory store endpoints, `agent-memory-2026-07-22` replaces that header and does not sit beside it. A memory store request that sends the two together is rejected with a 400.

The backend, which sends raw HTTP, should swap the value for those endpoints:

```
anthropic-beta: agent-memory-2026-07-22
```

Session calls keep `managed-agents-2026-04-01`, including the call that attaches a memory store to a session. The Anthropic SDK makes this choice automatically on `client.beta.memory_stores.*` calls.